**Q: I work with macOS Zoom at high magnification and keep losing my place in Claude Code's menus. Anything that helps?**

Set the `CLAUDE_CODE_ACCESSIBILITY` environment variable to `1`. In Bash or Zsh:

```bash
export CLAUDE_CODE_ACCESSIBILITY=1
```

Claude Code then keeps a terminal cursor visible for screen magnifiers such as macOS Zoom. The cursor follows the input caret while you type, and it follows the highlighted row in menus and panels such as `/config` and `/plugin`.

This is the option for people who use a magnifier instead of a screen reader. You don't need screen reader mode, which is a separate feature that replaces the visual interface with linear text.